# Worked example: scoring a niche research tool

The Optimization Function Selection skill, part of the bio-research plugin in Anthropic's knowledge-work-plugins repository, helps scientists state how a project's impact should be evaluated. Its treatment of cryo-EM tomography shows the method applied to a specialized technique.

**Step 1: Choose the framework.** Cryo-EM tomography is placed under technology development, whose two axes are how widely a technology is used and how critical it is. The choice matters because the skill lists using basic science metrics for a tool, or the reverse, as a warning sign. Basic science asks instead how much was learned and how general the object of study is.

**Step 2: Score breadth of use.** On "widely used," the technique is rated LOW, since it is complex, expensive and specialized.

**Step 3: Score criticality.** On "critical," it is rated VERY HIGH, because it generates data that cannot be obtained otherwise.

**Step 4: Reach an assessment.** The skill concludes that extreme criticality for a niche equals high impact.

**Step 5: Word the claim.** A scientist's words should signal the framework in use, according to the skill. Its proposed sentence for this example is "Enables 3D visualization of molecular machines in native cellular context." The verb "enables" is one that the skill associates with technology work.

A researcher applying these steps to their own tool has two further points to check. The skill flags the case in which a researcher and their principal investigator (PI) hold different frameworks and have not discussed it. It also advises that the project match the scientist's own values, on the grounds that "Life is too short for misaligned work."